# Listing Environments with the Anthropic Terraform Provider

The Anthropic Terraform provider manages an Anthropic organization and its Claude Managed Agents resources as code. It is in public beta, so breaking changes may require updates to a configuration. Its only official source address is `anthropics/anthropic`; a provider runs with access to your Anthropic credentials, and one installed from another address could read them.

One of the provider's data sources is `anthropic_beta_environments`. It returns environments in a single read-only attribute, `items`, which is a list with one entry per environment.

## Inputs

No argument in the schema is required. Three are optional:

| Argument | Type |
|---|---|
| `betas` | List of String |
| `include_archived` | Boolean |
| `max_items` | Number |

The `betas` argument concerns the `anthropic-beta` request header. The value `managed-agents-2026-04-01` is always sent in that header, whether or not `betas` is set. Values placed in the data source's `betas` list are sent in addition to that fixed value and to the `betas` configured on the provider itself.

## Outputs

Every entry in `items` carries nine read-only attributes. Four of them identify and describe the environment: `id`, `name`, `description` and `metadata`. The `scope` attribute gives its visibility, and `config` holds its configuration. The last three are timestamps: `created_at`, `updated_at` and `archived_at`.

Because all three arguments are optional, the shortest use of the data source is an empty block:

```hcl
data "anthropic_beta_environments" "all" {}
```